**Our company buys everything through Microsoft. I'd heard Claude was limited to AWS and Google outside Anthropic's own API, so is Claude Sonnet 5.5 off the table?**

That's mistaken, because Microsoft Foundry offers Claude Sonnet 5.5. It is one of seven platforms that carry the model:

- Microsoft Foundry
- Claude API
- Claude Platform on AWS
- Amazon Bedrock
- Amazon Bedrock (bedrock-runtime)
- Claude Models on Google Cloud (Google managed)
- Claude Models on Google Cloud (Anthropic managed)

Before committing, note the lifecycle status, which is Active (legacy). Claude Sonnet 5.5 is still available, but Claude Sonnet 5.6 is the current Sonnet model and the one to consider migrating to.